Supplying the organization ID from the shell environment works with the beta Anthropic Terraform provider only by way of a Terraform variable. On the Claude API, the provider block is the sole place that sets the ID. The route is therefore to declare `variable "organization_id" { type = string }`, write `provider "anthropic" { organization_id = var.organization_id }`, and export the value under the name that Terraform links to that variable:

```bash
export TF_VAR_organization_id="<organization UUID>"
```